**`web_search_result` fields**

A `web_search_result` block is one entry in the `content` array of a `web_search_tool_result` block, which the beta Claude Messages API (`POST /v1/messages`) returns for the web search tool. Besides its `type`, it has four fields: `url`, `title` and `encrypted_content` are strings, while `page_age` is either a string or null.

```json
{
  "type": "web_search_result",
  "url": "...",
  "title": "...",
  "encrypted_content": "...",
  "page_age": null
}
```